**Since early January 2027, a handful of people come back with empty saved instructions from the Compliance API's user preferences endpoint. What do they have in common?**

They may be members whose instructions are being withheld. On January 5, 2027, the Claude Compliance API's user preferences endpoint, which is in beta, started withholding some members' saved instructions.

The change affects some members in two groups: those who were part of a domain claim, and those who started moving their personal account's data into an organization. Belonging to a group doesn't mean that a member is affected, because only some are. An affected member appears to have no instructions, and that stays true even if they save new ones later. An empty result therefore doesn't prove that the member saved nothing.